**Runbook: switching a customer's billing organization through the Claude API**

Use this runbook when a Linked billing customer wants their requests charged to a different Claude organization that they own. Linked billing belongs to Claude Platform OAuth, a Beta Service that can change and might not suit production use.

**Precondition.** Confirm that a person with the Admin or Billing role in the target organization is available to approve right away. Step 2 opens a gap in which every request that bills this customer is refused, and only the code exchange in step 4 closes it.

1. Find out whether the customer already unlinked your app on their Linked platforms page. If they did, go to step 3.
2. Unlink the customer's user profile. Put your operator service account's access token in `ANTHROPIC_AUTH_TOKEN` and your app's client ID in `oauth_app_id`:

```bash
curl https://api.anthropic.com/v1/user_profiles/uprof_01HV9Z/unlink \
  -H "authorization: Bearer $ANTHROPIC_AUTH_TOKEN" \
  -H "anthropic-version: 2026-10-21" \
  -H "anthropic-beta: user-profiles-search-2026-08-30" \
  -H "content-type: application/json" \
  -d '{"oauth_app_id": "clid_01ABcDeFgHiJkLmNoPqRsTuV"}'
```

This call ends every connection that your app has on the profile, which is the same set that a revocation request with `user_profile_id` would end. Read `revoked_connection_ids` in the response. An empty list means that no connection was active.

3. Send the customer to approve again. Reuse the existing user profile and the same scope, and ask the approver to approve for the target organization.
4. Exchange the code from that approval.
5. Replace the stored `connection_id` with the new one. If your app uses the customer's OAuth tokens, store the new tokens as well.

**Done when** the profile shows as **Linked** in the Claude Console, this time through the target organization.